A communications coordinator at a small charity has an idea for a design tool add-on but no coding background, and she isn't sure what to give an AI coding assistant as a starting point. Anthropic growth marketer Austin Lau faced a similar gap when he built a Figma plugin that generates ad creative variations. His method was to build on resources that already existed: he pointed Claude Code to the existing Figma API docs. Working from that documentation, Claude did its own research and produced a prototype for him to experiment with. The prototype barely worked, but that was enough to prove the concept he had in mind, and it eventually led to a functional product. For the coordinator, the parallel step is to point Claude Code at the tool's existing documentation and treat a rough first build as a test of the idea.